Even when switching models looks like the biggest possible saving on a Claude API bill, prompt caching is still the first change to make. Levers that leave quality untouched are worked before those that exchange cost for intelligence, such as effort or model choice, because each tradeoff alters what the model can do. Size and sequence are therefore separate orderings: the fixed application order decides what happens when, while the shortlist ranked by savings ceiling shows only how large each opportunity is.